The team behind a freight-tracking dashboard calls Claude through Claude Platform on AWS. An engineer searches CloudTrail for a request using an ID that starts with `req_`, and wonders whether he has picked up the wrong identifier.

He has, because responses on Claude Platform on AWS carry two request IDs with different jobs:

| Header | Role | Use it for |
| --- | --- | --- |
| `x-amzn-requestid` | AWS request ID, primary, indexed in CloudTrail | CloudTrail lookups |
| `request-id` | Anthropic request ID, secondary | Anthropic support tickets |

For his CloudTrail search he needs the `x-amzn-requestid` value. He reads it through the SDK's raw-response accessor, the feature that gives access to response headers. In the Python SDK that accessor is `with_raw_response`. If he later opens a ticket with Anthropic about the same call, he quotes the `request-id` value there.